A publisher of chemistry homework software plans two Claude jobs in Microsoft Foundry: routine feedback on student answers, and a harder problem-writing job for which the developer has chosen Claude Opus 5.6. He wonders whether one hosting choice covers both.

Claude in Microsoft Foundry lets him choose hosting per deployment, and the two options carry different model lineups. Hosted on Azure is recommended for most workloads, yet it offers only some Opus, Sonnet, and Haiku models. The feedback job fits there if its model is among them. Hosted on Anthropic offers all Claude models available on Microsoft Foundry and is meant for workloads that need a model hosted only on Anthropic or a feature available only with that hosting. Claude Opus 5.6 is hosted on Anthropic only, so the problem-writing job goes there, after he checks that model's data retention requirement.